Pelanor's cloud cost platform lets users ask Claude questions such as "why did our database costs spike 40% last Tuesday?" According to Anthropic's case study, Claude answers by tracing the increase through specific microservices, identifying the code changes that triggered it and even finding the engineer responsible. Users can then dig deeper with follow-up questions in conversation. Pelanor chose Claude after evaluating Claude 3 Opus and later adopted Claude 4 Opus.